**The drafted reply that is no longer there**

Owen leads a help desk whose ticket agent runs on the Anthropic Python SDK's `tool_runner` with `compaction_control` enabled. Late in a run, the agent's history shows how the first ticket ended but not the wording of the reply drafted for it.

That is the expected trade-off of context compaction, which clears the conversation history, tool results included, and continues from a summary. Summaries inherently lose some information. In the Claude Cookbook's ticket-processing example (November 2025), ticket IDs, categories, priorities, teams, outcomes and progress status were retained. Full knowledge base article text, complete drafted responses and detailed classification reasoning were lost.

For ticket queues the loss is usually acceptable, because the tickets are largely independent and completion records are what matter. If Owen's task needed access to all previous details, compaction would be the wrong choice for it.